**Q: I use Claude Code with my Console API key every day and it works fine. Why is `claude --teleport` unavailable for me?**

Teleport has a stricter sign-in requirement than the setup you have. `claude --teleport`, the Claude Code command that pulls a cloud session into your terminal, requires claude.ai subscription authentication. An API key or a Console account doesn't meet that requirement.

To switch, run this in your shell and choose to sign in with claude.ai:

```bash
claude auth login
```

People who already sign in to claude.ai through an organization have a different thing to check. In that case, ask an Owner of the organization whether cloud sessions are turned on.